**Is there a catch-all host for Claude Tag Bundle Domains? Ideally I'd use it to block everything too.**

A catch-all exists, but only for allowing. With the Claude API's beta Update Bundle Domain endpoint, you make a Bundle's network rule allow every host by sending a list that holds just the asterisk:

```json
{
  "match": {
    "hosts": ["*"]
  }
}
```

Two restrictions apply. First, `*` cannot be used in a block rule, meaning a rule whose `action` is `{"type": "block"}`, so your block-everything idea can't be written this way. Second, `*` has to stand alone, and a list such as `["*", "example.com"]` is not permitted. A block rule lists hostnames, or `*.` followed by a domain.